Claude Security and smart reports are each partly inside Inference hooks, the Claude Enterprise feature that asks an organization's AI security server to allow or deny governed requests.

- **Not governed:** Claude Security's hosted scans (beta) of connected repositories, and the model calls Anthropic makes to build smart reports.
- **Governed:** a session a user opens to fix a finding, the Claude Security plugin in Claude Code, and what a user types or uploads when creating a smart report.